An agent is busy deduplicating a charity's volunteer roster when the coordinator realises that it needs the scheduling system connected right now. The developer's script sends the new tool list immediately and can't get it applied.

Claude Managed Agents (beta) updates a session's agent configuration only while the session is `idle`, and this one is `running`. The sequence has three steps:

1. Send a `user.interrupt` event by itself, with no other event alongside it.
2. Wait until the session's status is `idle`.
3. Send the update to `agent.tools` or `agent.mcp_servers`.

An interrupt has limits. It doesn't end a workflow run, so with a run open, whether running or paused, the update still returns a 400 error. In that case a `user.message` asks the agent to stop its runs, or the script waits until all have ended. With async tools, interrupting also ends the work that the agent waits for.